`slack_channel_set_up_settings_refused` and `slack_channel_set_up_environment_not_found` leave a Slack channel in the same state: set up, with nothing stored. In the Claude Tag API (beta, Claude Enterprise organizations only), their messages are, in order, with braces marking parts that vary:

```text
settings.{setting}: {reason}
```

```text
settings.environment_id: names no environment the organization can use
```

Recovery starts with correcting the setting. After that, either change the channel's settings or send the setup request again.